**Q: I'm new to Zoom's Meeting SDK in Unreal. What order do things happen in when my app joins or starts a meeting?**

The Meeting SDK skill of the partner-built Zoom plugin, in the anthropics/knowledge-work-plugins repository, includes an Unreal join/start pattern with four steps. All of them run through the wrapper, the layer through which Unreal code calls the SDK:

1. Initialize the wrapper SDK context.
2. Authenticate with a short-lived token or signature that your backend provides.
3. Trigger join or start through the wrapper API.
4. Bind the wrapper's event callbacks before user-interactive meeting controls.

Setup and authentication therefore come first, the join or start call follows, and the callbacks should be in place ahead of any control a user can operate.